**Which roles can write custom instructions in Claude Tag, and at what level?**

It depends on the scope, which is the level that the instructions cover. An Owner in your Claude organization can write them for any scope, including the **Slack** scope that spans every connected workspace and channel. A Claude Tag admin can write them for workspace and channel scopes. Channel members and channel managers can write them for the channel scope only, unless members are restricted by the **Channel member edits** setting; a channel manager keeps that ability in a channel assigned to them even when the setting is **Block**. The text is entered in the instructions field on a scope's page in admin settings or, for the channel scope, through the **Configure** link in any Claude reply footer.